During a video call with the owner of a wedding-planning agency, a freelance developer is asked how the reminder emails to vendors would read in a warmer tone. The application isn't built yet, and the developer has only a draft prompt in a notes file and a browser window shared on screen.

The Claude Console fits this moment. It is located at https://platform.claude.com/, and it lets a developer craft prompts and test them against Claude directly in the browser. The developer opens the Console, enters the draft prompt with a sample florist booking, and shows the owner the reply. After rewording the tone instruction, the developer tests the prompt again. The version that the owner approves is the one that later goes into the application's Claude API requests.